**Q: Tracing is on in Claude Code and I can see that Edit and Bash ran, but not which file or what command. Did I break something?**

Nothing is broken. Those details are gated. In Claude Code's OpenTelemetry traces (beta), the `claude_code.tool` span includes these four attributes only when `OTEL_LOG_TOOL_DETAILS` is set:

- `file_path`: the target file for the Read, Edit and Write tools
- `full_command`: the command string for the Bash tool
- `skill_name`: the skill's name for the Skill tool
- `subagent_type`: the subagent type for the Agent tool or the legacy Task tool

```bash
export OTEL_LOG_TOOL_DETAILS=1
claude
```

The variable isn't limited to these attributes. It adds tool arguments in other parts of the telemetry as well, so review what it exposes before you enable it.